The cloud administrator at a concert-ticketing firm is booked for weeks. A developer there assumes she needs his time to set something up inside Google Cloud so that Anthropic can tell whether her Cloud Run service's tokens are genuine.

With Workload Identity Federation (WIF) to the Claude API, token validation takes no extra Google Cloud configuration. A Google-signed identity token names `https://accounts.google.com` as its issuer, and Anthropic validates it directly through standard OpenID Connect (OIDC) discovery. Google publishes its discovery document publicly, so the federation issuer registered with Anthropic uses discovery mode:

```json
{
  "name": "gcp",
  "issuer_url": "https://accounts.google.com",
  "jwks": { "type": "discovery" }
}
```

That registration happens on the Anthropic side, in the Claude Console or through the Admin API. On Google's side, her Cloud Run service only needs a user-managed service account attached, and Google then issues its identity tokens automatically.